**Q: Our admin distributes hooks through managed settings. Can my Claude Agent SDK for TypeScript host notice when they don't load?**

It can from version 0.3.329. That release added a `system/informational` warning tagged `managed_hooks_not_loaded`, which appears when hooks in managed settings fail to load. Have your host look for that tag among the `system/informational` messages and then log it or show it.

Don't confuse it with a similar warning that came one release later. Version 0.3.330 added the tag `settings_not_in_effect`, which covers `settings` or a user, project or local settings file that fails validation. The `managed_hooks_not_loaded` tag is the one for hooks in managed settings.